Managing interview sessions through an assistant calls on tools with "interview" in their names. Two begin with get (`get_interview` and `get_interview_brief`), and the other three are `add_interview_guest`, `change_interview_host` and `cancel_interview`. The same tool list holds `get_current_user` and `get_my_availability`. The plugin that offers all seven is Rally's MCP server, which the Claude marketplace lists as rally-mcp.